Two maintainers of a remote-access tool disagree. One says the password-checking routine is protected code; the other says strangers can reach it. The Early Reachability Audit in the Claude Security plugin for Claude Code sides with the second.

It defines the authentication boundary as the code point where the peer's identity is established under the program's own model: the first successful credential check, key verification or session validation. Pre-authentication code is everything executable on a path from input acceptance to that point, including the authentication code itself. A path counts as pre-authentication when some execution reaches it before any mechanism has succeeded. If their tool supports both passwords and keys, the attacker chooses the mechanism, or engages none, so the password routine is pre-authentication code even when most users sign in with keys.